Anthropic found that agents do best with memory when the memory builds on tools they already use. For Claude, those tools include bash and code execution, the capabilities that make it effective at agentic tasks. A memory layer mounted directly onto a filesystem lets Claude rely on them, and that is how memory on Claude Managed Agents is designed.